After moving files between hosts, an operations engineer named Tomasz is unsure which copy of his MCP server's JSON description clients receive, or whether a redirect is involved. He has been tracing requests by hand.

The MCP Inspector web client (2.21.0 and later) answers this on one line. That description is a Server Card, the static JSON document describing a remote MCP server. With a Streamable HTTP or SSE connection open, Tomasz goes to **Connection Info**, then **Server Card**, and reads the **Source** line. It reports:

- whether the card came from the source saved at import or from the reserved `<server URL>/server-card`
- its origin: the same origin, or each origin that a redirect passed through
- whether the fetch used HTTPS
- when the fetch happened
- the card's `ETag`